**How two access tokens can end up reading one MCP cache**

One caller lists tools with access token A, and a second caller holding token B is later served the same cached list. The Model Context Protocol (MCP) specification, version 2026-07-28, permits this outcome. A client may store the result of an authenticated `tools/list` call and share it beyond the authorization context in which it was first requested, provided the server marked it as shareable. That marking is `cacheScope: "public"`. Had the server sent `"private"`, a different access token would have required a different cache.